**Our private GitHub repo definitely exists, I'm looking at it right now, but marketplace validation says it isn't found. Why?**

Validation has no credentials for it. The `validate_repository` endpoint in the Claude Enterprise Plugins API reads the repository anonymously, so a private repository is reported as not found. For a private repository, upload a `.zip` of the marketplace directory to `validate_archive` instead.

The archive route does not solve every case. Both endpoints read anonymously any plugin source that lives on GitHub outside the repository, so a private plugin source is also reported as not found. You may see a different message, too: validation can report that a GitHub sign-in is needed, with the report code `marketplace_repo_sign_in_required`.